**Pod name and sandbox name don't always agree**

Knowing what a `sandbox` object is called doesn't guarantee that you know what its pod is called. In self-hosted Claude Managed Agents the two can differ, on GKE and on other clusters. The expression `${POD:-${SANDBOX:?}}` in the pod delete covers both cases: it uses `POD` when that has a value and falls back to `SANDBOX`, the sandbox's name, otherwise. The value comes from the annotation `agents.x-k8s.io/pod-name`:

```bash
POD=$(kubectl -n cma get sandbox "${SANDBOX:?}" -o jsonpath='{.metadata.annotations.agents\.x-k8s\.io/pod-name}')
```